A real-estate listings site sends every task to one Opus model, from tagging listing text to drafting market reports. The developer wants to see what else is on offer and fears that cheaper options hold less text.

Apart from Claude Opus 5.6, the current Claude lineup has three models. Each has a 1M-token context window and 128K max output, so size does not separate them.

| Model | Input / output per million tokens | Thinking | Reliable knowledge cutoff |
| :--- | :--- | :--- | :--- |
| Claude Fable 5.2 | $8 / $40 | Adaptive, always on | June 2026 |
| Claude Sonnet 5.6 | $2 / $10 | Adaptive, always on | October 2026 |
| Claude Haiku 5.5 | From $0.10 / $0.50 | Adaptive | June 2026 |

Adaptive thinking means the model decides how much to think. He can trial Claude Haiku 5.5, the lowest-priced, on the high-volume tagging and compare the others on reports.